**Picking one model that travels**

An esports organizer's software registers teams on third-party tournament websites. Its engineer maintains separate prompts and test suites for each cloud deployment and would rather standardize on a single Claude model that can work those sites everywhere she ships: Amazon Bedrock (bedrock-runtime), Claude Platform on AWS and Microsoft Foundry (hosted on Azure).

The browser use tool (`browser_toolset_20260801`) lets Claude navigate, read and click in a browser that her application runs. Seven models support it through the Messages API on all three platforms:

- Claude Opus 5.5, Claude Opus 5 and Claude Opus 4.8
- Claude Sonnet 5.6, Claude Sonnet 5.5 and Claude Sonnet 5
- Claude Haiku 5.5

Any of these serves as her common model. Claude Opus 5.6 and the Fable and Mythos models don't qualify, because Azure-hosted Foundry lists none of them for this tool.